**Q: I'm an engineer evaluating Anthropic's commerce agent blueprint. What's in the repo, which Claude interfaces can I build on, and can I see it work before committing time?**

A: The repository holds complete, working implementations of two agents: a shopping agent for customers and a merchant agent for the people running the store. They can be built using the Messages API, the Agent SDK or Claude Managed Agents, which Anthropic listed as beta at launch. You can watch both agents run in a self-guided demo before writing any code. After that, you work with Claude Code to customize them to your catalogs, policies, brand and more.